Before his small design studio adds a new tool to Claude, the operations lead wants to know exactly what it brings along and which address it connects to.

For Bolta for Social Media, a plugin in the Claude marketplace for planning, writing and scheduling posts, the listing's "What's included" area answers him. It names one connector, Bolta, which connects to `mcp.bolta.ai`. Three further components come with it: `bolta`, which runs social media in Bolta; `clearing-house`, which advises on items waiting for the user's yes; and `community-triage`, which sorts waiting comments and mentions. His inventory for the studio therefore has four entries: the Bolta connector at `mcp.bolta.ai`, plus `bolta`, `clearing-house` and `community-triage`.